**Our CI only runs on code changes. Editing CLAUDE.md is just editing docs, so it doesn't need testing, right?**

It does need testing. CLAUDE.md, skills, and hooks steer Claude Code, so that configuration deserves the regression testing that code gets. Claude Academy's AI-native SDLC playbook runs an eval suite (prompts plus acceptance checks) non-interactively in CI on any change to those files, and also on a schedule. Its example GitHub Actions workflow, `.github/workflows/agent-evals.yml`, uses these triggers:

```yaml
on:
  pull_request:
    paths: ['CLAUDE.md', '.claude/**', 'evals/**']
  schedule:
    - cron: '0 2 * * *'
```

A pull request touching any of those paths starts the suite, and the cron entry runs it nightly.